A quiz on a correlation matrix is a follow-up that users can request in the Claude app, on web or desktop at claude.ai, after Claude charts an uploaded CSV. Claude picks cells from the matrix, the user says what they would conclude, and Claude catches overclaims before the findings are presented. An example prompt: "Quiz me on the matrix. Show me a few cells and ask what I'd conclude — catch me if I read causation into a confound."